Reaching a model later than Claude 5.5 after a refusal takes an explicit choice when the Claude API request has a schema and asks for a Claude 5.5 or earlier model. Default routing, `fallbacks: "default"`, passes over the later models and may leave the refusal in place. Naming the model has consequences too: the attempt obeys that model's rules, rarely ending in `schema_enforcement_failed`, and the API responds with a 400 error if the request includes a strict server tool that isn't code execution. In the server-side fallback beta, that choice is made by listing the model in `fallbacks`.